**Q: Some of our members have Cowork's features turned on right inside claude.ai chat. Where does their connector usage show up, and why doesn't a colleague's organization see that field at all?**

That setup is called Chat and Cowork unified. In Get Connector Usage results (`GET /v1/organizations/analytics/connectors`, beta Claude API, Claude Enterprise plan, `read:analytics` scope), the optional `chat_cowork_unified_metrics` field reports connector use recorded while members had it turned on. It has two parts: `chat` for chat conversations and `sessions` for Cowork sessions. The field is omitted from the response where Chat and Cowork unified is not available, so your parser should handle its absence. In date-range mode (`starting_date`/`ending_date`), a count is null where it cannot be computed.